To review only the changes since its last complete review, the pull request review crew (anthropics/claude-quickstarts) needs a record of the head it last finished. A check run on that head holds this, together with the number of people who must approve. A force push, a merge into the branch or a missing record each lead to a review of the entire pull request, and the classifier reads all of it in every case. The record is the mark, a check run named `review-crew / mark`.